Deciding when to try again after hitting a rate limit depends on reset and retry information from the server. Developers who evaluate Claude with an official OpenAI SDK get that information under familiar names, since Anthropic's compatibility layer for the Claude API supports the relevant OpenAI headers in full. For the request limit's reset, look at `x-ratelimit-reset-requests`. The token limit's counterpart is `x-ratelimit-reset-tokens`. The third supported header in this group is `retry-after`.